The empty-list outcome of a Claude API cost review is a shortlist with no recommended levers on it. A lever is a single way to cut spend, such as prompt caching, batch processing or a change of model. Each lever is sized by its savings ceiling, the most it could remove from the bill. On a small bill, every ceiling can be too low to justify the work of validating it. The reviewer then reports plainly that nothing is worth changing, and the review counts as successful.